**Three Fin deployments compared: Synthesia, Fundrise and Lightspeed**

Fin is the AI customer support agent that Intercom builds on Claude. Anthropic's case study of Intercom illustrates its results with three customers of different sizes, each measured in its own way.

| Company | Stage | Period | Main automation figure |
|---|---|---|---|
| Synthesia (software) | Startup | Within six months of implementing Fin | Self-serve support rates as high as 87% |
| Fundrise (real estate investment platform) | Growing company | Within three months of implementing Fin | Over 50% of total support volume automated |
| Lightspeed | Large enterprise | Not stated | Resolution rates of up to 65% |

Synthesia's results are also given as totals. In that six-month window the agent resolved over 6,000 conversations and saved over 1,300 hours.

For Fundrise, the automation figure comes paired with a quality measure, a 95% response accuracy rate. During seasonal support spikes, Fin helped reduce case volume by nearly 50% year-over-year. The company's Investor Relations team could then turn to complex investment strategy questions rather than routine password resets or account statement queries.

Lightspeed is cited to show that Fin can scale while maintaining quality. It uses AI across global support operations, and its customer satisfaction scores stayed stable. Lightspeed's AI system was involved in 99% of conversations, which enabled support agents to close 31% more conversations daily while training time and costs to serve went down.

The three headline percentages carry different labels (self-serve rate, share of volume automated and resolution rate), and two of them are upper figures, so they do not form a ranking.